**Why a short question costs so much late in a session**

Ravi has been debugging with Claude Code since morning. Claude has read twenty files and produced fifteen diffs. His latest prompts are single lines, yet his usage keeps climbing and he can't see why.

The new prompt is only one of three things that Claude Code sends to the model on every turn. The other two are the conversation so far, meaning every earlier message in the session, and the project context, meaning the `CLAUDE.md` file and any files Claude has read.

The conversation grows fastest. Each of Ravi's one-line messages carries those twenty files and fifteen diffs along with it, and this accumulation is the origin of both cost and context limits. Running `/compact` to summarize the history, or `/clear` to wipe it irreversibly, lightens later turns.